# Glossary: web search and web fetch types in the Claude API beta Messages API

**`BetaWebSearchToolResultBlockContent`** is the content of a web search tool result block. It holds either an array of `BetaWebSearchResultBlock` results or a single error object of type `BetaWebSearchToolResultErrorObject`.

**`BetaWebSearchResultBlock`** is one search result. Its tag is `type: "web_search_result"`. It has a `url` string, a `title` string, an `encrypted_content` string and a `page_age` that is either a string or null.

**`BetaWebSearchResultBlockParam`** is the input counterpart of the result block. The tag and the fields match, except that `page_age` becomes optional.

**`BetaWebFetchURLSources`** belongs to the web fetch tool and sets which sources add to the URLs that the tool may fetch. Its keys are tagged variants. For `user_input` the choice is between `all` and `none`. Each of its two tool filters accepts `all`, `none`, `only` or `except`. Under `only`, the results of the named tools count and the rest do not. Under `except`, every result counts other than those of the named tools. A tool named in either kind of filter has to be declared in the request's `tools[]`.

**`BetaWebFetchURLSourceToolReference`** is a single entry in a tool filter's `tools` list. It consists of the tag `type: "tool_reference"` and a `name` string, and the name must match a tool that the same request declares in `tools[]`.